A person who only wants to learn from an MCP group, with no commitment, fits the Observer level. Someone ready to contribute without carrying full member responsibilities is a Participant. Accepting accountability in exchange for decision rights, primarily in Working Groups, describes a WG Member, and supplying operational continuity is the role of Leads and Facilitators. Together these four levels make up tiered participation in SEP-2149, the Final Model Context Protocol group governance proposal created on 2025-01-15.